Three workers with three separate keys, each sending 250 requests a minute to Claude Platform's `/v1/compliance/*` endpoints, together ask for 750 requests a minute. That is over the limit if they belong to the same parent organization, even when they act for different linked organizations or call different endpoints. All of those calls draw on one pool of 600 per minute, so extra keys buy no throughput. Calls to remote session endpoints face an additional budget as well. The pool in question is the Compliance API rate limit, which is set per parent organization.